The maintenance supervisor at a paper mill has a list of questions after a rough night shift. Which devices are registered? What are they reading now, and what did they read yesterday? Is the system itself healthy? His mill has a Litmus Edge deployment, and he wants to know whether Claude could reach that information.

Litmus MCP, a plugin on the Claude marketplace, is built for this access. According to its listing, it gives Claude access to a user's Litmus Edge deployment to do five things:

- browse DeviceHub devices and tags
- read real-time and historical process data
- manage Digital Twins
- inspect system health
- reach the full Litmus SDK surface

His device question falls under browsing DeviceHub, his readings under real-time and historical process data, and his last question under system health. The access runs through a Litmus MCP Server that he runs on his own network.